Fathom is a plugin that appears in the Claude marketplace on claude.com, where its listing carries the title "Fathom – Your Meeting Intelligence Layer". The tagline beneath that title reads "Your meeting notes, transcripts, and context – now part of every Claude conversation". In other words, the listing presents the plugin as a way to bring a person's meeting material into their conversations with Claude.